Under 500ms and under 2 seconds are two latency targets for AI features in Zoom meetings. The 2-second figure applies to sentiment, with the advice to batch every 10-15 seconds. The 500ms figure applies to live captions, where the advice is a streaming speech-to-text service such as Deepgram or AssemblyAI. Both targets are set under "Latency Considerations" in the AI Integration guide of the Zoom plugin for Claude, in anthropics/knowledge-work-plugins.